**Q: Before adding an MCP-backed plugin I like to see its full tool surface. What does Dealpuffin expose?**

Dealpuffin, a plugin that the Claude marketplace describes as a SaaS coupon marketplace for early adopters, lists 14 tools:

- `connect_coupon_provider`
- `connect_proof_point`
- `create_review`
- `get_product`
- `list_categories`
- `list_my_coupons`
- `list_wishes`
- `publish_coupon`
- `reveal_offer`
- `search_offers`
- `submit_feedback`
- `submit_product`
- `update_product`
- `update_proof_config`

According to its listing, the plugin works through the Dealpuffin skill and remote MCP (Model Context Protocol). It helps Claude find and claim real SaaS promo codes, and it helps founders list products, sync billing coupons, publish deals, attach verified proof points and manage reviews.